Subclasses of `Anthropic::Errors::APIError` are what the Anthropic Ruby SDK raises in two situations: when it can't connect to the Claude API, and when the API answers with an error status in the 4xx or 5xx range. Rescuing the parent class therefore catches either case.

```ruby
anthropic = Anthropic::Client.new
begin
  anthropic.messages.create(
    max_tokens: 1024,
    messages: [{role: "user", content: "Hello, Claude"}],
    model: :"claude-opus-5-6"
  )
rescue Anthropic::Errors::APIError => e
  puts e.class
end
```